# Review of a Claude Desktop configuration for a third-party deployment

An administrator proposes these managed-configuration keys for Claude Desktop on 3P:

```json
{
  "organizationInstructions": "Answer in British English.\nUse metric units.",
  "requireCoworkFullVmSandbox": true,
  "deploymentMode": "p1",
  "disableDeepLinkRegistration": true
}
```

**`organizationInstructions`: approved, with two notes.** The text is appended to Claude's system prompt (version 1.37937.0 onward), and Claude is told that it takes priority over a user's personal preferences. It is guidance that the model follows, so do not count it as an enforced control. The line break survives in JSON, `.mobileconfig` and `.reg` files, but the Group Policy (ADMX) and Intune text box holds one line only. If the text grows past 3,000 characters, the whole value is ignored with a configuration error. It is not cut to fit.

**`requireCoworkFullVmSandbox`: remove.** The key (boolean, default false, since 1.2581.0) is described as running tools in an isolated VM instead of the host, with slower file access and no host-process tools. It is deprecated: on third-party deployments the app no longer reads it, so `true` is ignored. The Admin Console does not offer it either.

**`deploymentMode`: fix the value.** The valid values are `any`, `3p` and `1p`, read since version 4.16336.0. A misspelling counts as `3p`, which keeps the app on the connection that the configuration names, with no Claude.ai sign-in. These keys name no connection, and in that case `3p` opens Claude.ai sign-in.

**`disableDeepLinkRegistration`: confirm the cost.** This boolean (default false, since 1.6889.0) stops websites and external apps from opening Claude Desktop through claude:// links. The Claude tab then offers no sign-in to a connector that comes with a plugin, because that sign-in needs a claude:// link to return to the app.